**Q: First time working with Zoom Contact Center here. What do I call to add one person's profile, then look it up, change it or remove it later?**

Send POST `/contact_center/users` to create one user profile; its operation ID is `createUser`. GET on the same path lists user profiles, under the operation ID `users`.

For later work on a single profile, the Zoom Contact Center API uses `/contact_center/users/{userId}`. GET reads the profile (`userGet`), PATCH updates it (`userUpdate`) and DELETE deletes it (`userDelete`). These paths come from the endpoint inventory in the Zoom plugin of Anthropic's knowledge-work-plugins repository, where the base URL is `https://api.zoom.us/v2`.